A developer at an industrial equipment maker keeps pasting chunks of repair manuals into prompts by hand so that a model can answer technicians' questions about the company's machines. The workaround is slow, and he wants the model to work from the company's own material in a lasting way.

Amazon Bedrock addresses this. It lets users privately customize Anthropic's Claude models with their own data, using techniques such as fine-tuning and Retrieval Augmented Generation (RAG). Fine-tuning trains a model further on supplied examples, while RAG retrieves relevant material and gives it to the model when a question arrives. The repair manuals are the company's data in this case, so the developer can use these techniques in Amazon Bedrock to adapt Claude to them. Amazon Bedrock is fully managed and serverless, so he has no infrastructure to run.